**Q: When the dcf-model skill says "sensitivity tables", that means Excel's What-If Data Table, surely?**

No. The dcf-model skill in Anthropic's financial-services GitHub repository includes a terminology reminder on exactly this point. Its sensitivity tables are simple 2D grids with row headers, column headers and a formula in each data cell. They are not Excel's "Data Table" feature, the one reached through Data → What-If Analysis → Data Table.

The skill has Claude write a regular Excel formula into every cell using openpyxl, the Python library it uses when generating a standalone .xlsx file. If Claude is running inside Excel in the Office JS environment, the skill says to translate its openpyxl examples to Office JS API calls, with the same principles applying.